When Claude stops to ask her junior developers a question in Claude Code, a tech lead wants them reminded to read the ticket first. She wrote a custom pop-up for that moment, but the standard one keeps appearing instead.

The dialog is the `AskUserQuestion` render site, and the `ui.render` hook of a mod (a Claude Code plugin with JavaScript hooks) can't replace it. The hook can add to it. `next(e)` returns a reference to Claude Code's drawing, and the returned tree must hold that reference exactly once, with the mod's elements above it:

```javascript
on('ui.render', { component: 'AskUserQuestion' }, async ($, e, next) => {
  const { Box, Text } = $.ui.resolve(e)
  const theirs = await next(e)
  return Box({ flexDirection: 'column', children: [Text({ children: ['Check the ticket first'] }), theirs] })
})
```

With any other tree, Claude Code draws its own dialog. The site works in the terminal, the Desktop app, and the VS Code extension.